A build engineer named Tomás gets different results from the same agent script on his laptop and on a colleague's. His workaround is to rename his personal configuration folder before every test run.

The Claude Agent SDK has an option for choosing which filesystem-based settings load: `settingSources` in TypeScript, `setting_sources` in Python. An explicit list containing any of `"user"`, `"project"` and `"local"` opts in to those sources. An empty array disables user, project, and local settings.

To use only the repository's shared settings, Tomás passes this to `query()` in TypeScript:

```typescript
options: {
  settingSources: ["project"],
  allowedTools: ["Read", "Edit", "Bash"]
}
```

Passing `settingSources: []` would drop all three sources. Even then, some inputs are still read, such as managed policy settings and the global `~/.claude.json` config.